**How do I turn on auto-reload for credits? We pay by ACH on self-serve Claude Enterprise.**

*We buy our usage credits by hand each time, and I'd love for the balance to top itself up.*

ACH bank transfer can't do that: auto-reload for credits isn't available with ACH payments on self-serve Claude Enterprise plans. The fix is to add a credit card to your account, which lets you set up auto-reload. If you stay with ACH alone, you can still purchase credits that way, but you start each transfer yourself from your bank's interface, and the credits reach your account only once the payment settles.